**Q: Where do I start and stop the timer for model latency in a Claude API eval? Right now it wraps my whole case function.**

Narrow it to the final successful request. A timer around the whole function measures your test rig along with the model. Keep these out of the model-latency column:

- client-side retries
- backoff sleeps between attempts
- time spent queued locally behind a semaphore (your concurrency limiter)
- post-processing of the output

With those included, whichever variant happened to hit more transient errors looks slower, even when its successful requests were just as quick. Your existing measurement is still worth keeping if total elapsed time matters to you. Record it as total wall-clock time in a separate column, so it never gets read as model latency.